With expiry reminders all set, a developer at a river-cruise operator asks what other upkeep the links between Claude and the company's internal servers will need over a season.

Three jobs arise for a Claude Enterprise MCP tunnel apart from tracking dates.

When the excursions team stands up a new server that needs a route, or a setting has to change, the developer deploys it by applying a change to the tunnel stack.

The limit on tunnel clients matters if the deployment uses Helm. An install that must run at the tunnel client limit needs its rollout strategy changed.

Retirement is the third job. Once the company stops using a tunnel, such as the one for last year's itinerary system, the developer removes that tunnel.

Helm commands for this work use `values.yaml` and the name `mcp-tunnel` unless a step says otherwise or the install has another name.